`nextStep` chooses the action for one tool call in the Claude Managed Agents (beta) TypeScript reference loop. It reads the tracked state, falling back to `evaluated_permission`. State `ask` yields `confirm` (prompt the user), and `allow` yields `run` for `agent.custom_tool_use` calls only. Denied, closed and non-custom calls get no step. A custom call with any other value isn't run: the step rejects and the process exits.

```typescript
const state = states.get(call.id) ?? call.evaluated_permission;
if (state === "ask") return confirm;
if (call.type !== "agent.custom_tool_use" || state === "deny" || state === "closed") return;
if (state === "allow") return run;
return () => Promise.reject(new Error(`Not running ${call.id}: its permission is ${state}`));
```